# Who retries a fast mode request: the SDK or the application

Responsibility for retrying a Claude fast mode request (`speed: "fast"`) sits with the Anthropic SDK until the application takes it over.

Left at its defaults, the SDK answers a fast mode `429` by waiting as long as the `retry-after` header says and resending, up to two times. Continuous token replenishment in fast mode rate limits usually keeps that wait short.

One setting changes the count: `max_retries` in Python, `maxRetries` in TypeScript and PHP, `.maxRetries()` in Java, `MaxRetries` in C#, `option.WithMaxRetries()` in Go, and `.max_retries()` in Rust. At `0`, a rate limit error fails immediately, letting a standard-speed fallback begin. Overloaded and internal server errors lose their automatic retries too, and resending them becomes the application's job.

This Python helper takes on that job:

```python
import anthropic

client = anthropic.Anthropic()


def send(max_attempts=3, **params):
    try:
        return client.with_options(max_retries=0).messages.create(**params)
    except anthropic.RateLimitError:
        if params.get("speed") == "fast":
            del params["speed"]
            return send(**params)
        raise
    except (anthropic.APIStatusError, anthropic.APIConnectionError) as error:
        if isinstance(error, anthropic.APIStatusError) and error.status_code < 500:
            raise
        if max_attempts > 1:
            return send(max_attempts=max_attempts - 1, **params)
        raise
```

`with_options` applies the zero-retry setting to that call alone. Errors then split three ways. A rate limit error on a fast request triggers a resend without `speed`, and on any other request it propagates. Another status error under 500 propagates straight away. A connection failure or a status of 500 or higher resends the unchanged request until `max_attempts`, 3 by default, is used up.